Two sheets, one named DCF and one named WACC (the weighted average cost of capital calculation), are required in a finished discounted cash flow workbook, and the sensitivity tables sit at the bottom of the DCF sheet, fully populated with formulas. Delivery also depends on Bear/Base/Bull scenario blocks covering the projection years, a functional case selector pointing at the right blocks, comments on every hardcoded input, and professional borders around major sections. This mandatory pre-delivery verification comes from the dcf-model skill in Anthropic's anthropics/financial-services GitHub repository.